**Q: My Claude Code cloud session was waiting on me to approve an MCP connector call. I left it for a while and came back to an expired environment. Doesn't waiting for approval keep it alive?**

It doesn't. In an Anthropic-hosted environment, the VM behind a cloud session pauses after a stretch of inactivity, and it can be reclaimed later. Time spent waiting for you to approve an MCP (Model Context Protocol) connector tool call counts as inactivity, and so does time spent waiting for you to sign in to an MCP server. The session can expire in the middle of either wait.

If the VM has been reclaimed, reopen the session from claude.ai/code to get a fresh VM with your conversation history restored.